**Is file upload on automatically when Claude drives a browser?**

No. Among the browser features introduced on the Claude API on August 19, 2026, file upload was the one described as opt-in. It sat beside download reporting, tab management, form input, and element references, all layered on top of control by screenshots and clicks. The same toolset read a page's tabs, forms, elements, and accessibility tree directly. These abilities belonged to the browser use tool, `browser_toolset_20260801`, which drove a browser hosted by the developer's application.